**Choosing between hand-written tool handling and the SDK tool runner on Claude Platform**

Someone has to execute the tools that Claude requests and report back what happened, failures as well as successes. A developer who wants custom control over how each tool executes writes that code directly: it reads the `tool_use` blocks in the Claude API response and answers them with `tool_result` blocks. A developer with no such requirement can hand both jobs, running the tools and sending the results, to the SDK feature called the tool runner.